**If Claude Code sessions bypass the gateway and export to our collector, how do they authenticate? Do they pass along the developer's gateway login token?**

The token is never passed along. When a Claude apps gateway managed policy names your collector through `OTEL_EXPORTER_OTLP_ENDPOINT`, sessions never send the developer's gateway session token to that collector.

To authenticate, set `OTEL_EXPORTER_OTLP_HEADERS` in the same policy `env` block as the endpoint. Don't use the `otelHeadersHelper` setting for this: if it's set in any settings source, by you or the developer, Claude Code keeps the export on the gateway relay. Direct export requires Claude Code v2.1.265 or later on each developer's machine, and earlier clients use the relay.